Overnight, an agent on Claude Opus 5.6 ports an airline's old crew-rostering code to a new language. Some mornings it has gone far down a poor design, so the team wants another model to offer a course correction during the run.

The Claude API's advisor tool (beta, header `advisor-tool-2026-03-01`) fits: the executor keeps working and consults an advisor model mid-generation. Claude Opus 5.6, meant for long-running agentic coding and knowledge work, accepts nine advisors as executor: `claude-mythos-5-2`, `claude-fable-5-2`, `claude-mythos-5-1`, `claude-fable-5-1`, `claude-mythos-5`, `claude-fable-5`, `claude-opus-5-6`, `claude-opus-5-5` and `claude-opus-5`. Sonnet, Haiku and Opus 4.x advisors are not among them, and an invalid pair returns a `400 invalid_request_error`.

The relevant Messages API fields, with Claude Fable 5.1 advising:

```json
{
  "model": "claude-opus-5-6",
  "tools": [
    {"type": "advisor_20260301", "name": "advisor", "model": "claude-fable-5-1"}
  ]
}
```